Microsoft Foundry identifies a Claude model in a request by its deployment name, so the deployment name is what the request sends. Deployments default to the Claude API model ID, or to the alias where one exists. For Claude Opus 5.6, that default is `claude-opus-5-6`. For model lifecycle, Foundry follows the Claude API schedule.